Before a planned model upgrade, the engineer behind a grant-application reviewer searches the codebase and finds a fixed reasoning allowance in several Claude API calls. He needs to know which targets will tolerate it. The parameter is `budget_tokens`, the token cap inside `thinking`, and its status depends on the model:

- Opus 4.6 and Sonnet 4.6: deprecated.
- Fable / Mythos 5/5.1/5.2, Opus 4.7+ and Sonnet 5+: removed, so any request containing it fails with a 400.

A move to Sonnet 4.6 leaves him on a deprecated parameter, while a move to Opus 4.7 or Sonnet 5 breaks those calls outright. All of these models are meant to use adaptive thinking, so the lasting fix in the Python SDK is the same edit everywhere:

```python
# before
thinking={"type": "enabled", "budget_tokens": 2048}
# after
thinking={"type": "adaptive"}
```